**Q: My search keeps missing passages that only make sense if you know which document they came from. Is there a known fix?**

You are describing a common weakness of basic retrieval-augmented generation (RAG): documents are split into chunks, and a chunk embedded in isolation often lacks sufficient context. The technique aimed at it is Contextual Embeddings, presented in the Claude Cookbook contextual retrieval guide of September 13, 2024.

Claude generates a brief description that "situates" each chunk within its source document. You then embed the chunk together with that description, so the resulting vector represents more than the chunk's bare text. Averaged across all data sources Anthropic tested for that guide, Contextual Embeddings reduced the top-20-chunk retrieval failure rate by 35%.